**Q: My computer was off for three days. Will my daily scheduled task in Claude Desktop on 3P fire three times when I turn it back on?**

It fires once. In Claude Desktop on third-party (3P), scheduled tasks need the device awake and the app open, and a task that misses its time runs once after the device wakes or the app opens. When several scheduled times were missed, the task runs for the latest one only. The task's **History** shows the earlier ones together as one **Skipped** entry.

Catch-up also has a cutoff. A recurring task doesn't run for a missed time that is more than seven days old, and that time isn't listed.